**My manager keeps asking how our texts are performing overall. Does the Sent connector give Claude any reporting, or is it only for sending?**

Reporting is included. The Sent connector gives Claude three analytics views: the deliverability rate, message volume over time, and the total number of contacts. The tools with the `dashboard` prefix are `dashboard.deliverability`, `dashboard.messages_sent` and `dashboard.contacts`. If your manager wants a channel-by-channel picture, the connector's contact features can also check message counts and success rates by channel, where the channels Sent supports are SMS, WhatsApp and RCS.